**Q: First-touch attribution is the one that shows what finally pushed someone to buy, right?**

That describes last touch. According to the performance-report skill in Anthropic's marketing plugin, last-touch attribution gives 100% of the credit for a conversion to the last interaction before it. That makes it best for understanding final conversion triggers, but it ignores awareness and nurture. First-touch attribution does the opposite and gives 100% of the credit to the first interaction. It is best for understanding top-of-funnel effectiveness, and its limitation is that it ignores nurture and the drivers of conversion.